The claude.ai Team plan gives an organization two routes for following Claude Code usage by its subscribers. One is the Analytics dashboard in claude.ai, offered on Team and Enterprise plans. The other is OpenTelemetry export, which runs on any plan. A third route, the Claude Enterprise Analytics API, is closed to Team organizations because it isn't available outside Claude Enterprise. The Admin API isn't available to organizations on the Team plan either.